A contractor is wiring up an event-ticketing platform so that venues pay for Claude usage through their own organizations. He starts from a generic OAuth request he wrote for another service, with a client ID, a redirect URI, and a scope. Nothing in his template says what kind of connection he wants.

The feature is Linked billing, in beta on the Claude API. Its approval begins with a pushed authorization request, in which the back end posts the approval's details to `https://auth.claude.com/v1/oauth/par`. Two fields in the JSON body mark the request as a Linked billing one:

```python
"connection_type": "organization_shared",
"connection_auth_target": "platform",
```

He adds both with exactly these values. They travel alongside the other fields, including the `billing:attribution` scope and the `user_profile_id` of the profile that stands for the venue.